**When Claude edits with the text editor tool, does it always send me a rewritten copy of the whole file to save?**

No. The Claude API's text editor tool has commands for targeted changes: `str_replace` swaps old text for new text, and `insert` adds text at a specific line number. A `str_replace` request looks like this:

```json
{
  "type": "tool_use",
  "id": "toolu_01A09q90qw90lq917835lq9",
  "name": "str_replace_based_edit_tool",
  "input": {
    "command": "str_replace",
    "path": "primes.py",
    "old_str": "for num in range(2, limit + 1)",
    "new_str": "for num in range(2, limit + 1):"
  }
}
```

Your application pulls out the file path, the old text and the new text, makes the replacement in the file, and returns the result to Claude. `old_str` must match exactly, including whitespace and indentation.